**Did the tool call pass through this cluster?**

Once Claude has used a tool on a tunneled connector, the question is whether the request went through your Claude Enterprise MCP tunnel on Kubernetes. The answer is in the recent log of the stack's proxy. Run this promptly, since a call older than 2 minutes falls outside the `--since=2m` window:

```bash
kubectl -n mcp-tunnel logs -l app.kubernetes.io/component=gateway \
  -c mcp-proxy --prefix --tail=-1 --since=2m | grep "request completed"
```

The `-c mcp-proxy` flag picks the proxy container in the gateway pods, and the filter leaves only the lines that contain `request completed`.